Granting Claude access to a whole documents folder is unnecessary when a task concerns a single client account or deliverable. A narrower choice serves the task: a folder limited to that one project or stream of work, with its templates, source materials and related documents inside. In Claude Cowork this is the working folder, and the best results come when it contains the context for what the user is doing.